Jonah plans weddings and talks through vendor lists with Claude Desktop by voice. Two small things slowed him down. When a conversation belonged to a new client, the menu for filing it gave him no way to create a fresh project on the spot. He also wanted a key that would stop the voice conversation.

Both were handled in Claude Desktop v1.26832.0, released on 2026-08-06. The "Add to project" menu gained a "Start a new project" option, and choosing it opens the create-project dialog. The same version added Esc as a way to end voice mode in the chat composer. On v1.26832.0 or later, Jonah can press Esc when he finishes talking, open "Add to project", and choose "Start a new project" for the new couple.